Content in a `system.message` event, as Claude Managed Agents treats it, is privileged system-level context with a lasting scope. It takes effect on the turn that it accompanies and continues to apply to all later turns of the same session. A revised constraint sent this way on the third turn still applies on the tenth. The event is limited to supported primary models, among them Claude Haiku 5.5 and Claude Opus 4.8 and later; with Claude Sonnet 5 as the primary model it is rejected.